Hikers use a trail app to ask whether a route is open today. The Python backend lets Claude search the web and expects a status record in return. Sometimes the stored record is a sentence such as "Let me check that," or JSON written before the search finished.

The request combines a server tool (web search) with JSON outputs, the structured outputs feature set through `output_config.format`. Such a response can contain several `text` blocks. Earlier ones may hold JSON or text that Claude wrote around the tool call, and the JSON to use sits in the last `text` block.

The backend was calling the SDK's parse helper. In both Python and TypeScript, the parse helpers read the first `text` block, which makes them the wrong choice here. The fix is to call `client.messages.create()`, pick the final `text` block from the response content, and parse that block's JSON.